**Automating software that only has a screen**

A logistics company needs an agent to check shipments on a carrier's website and then enter them in an old desktop program. Neither system offers an API, and the recorded click scripts break often.

Claude Platform has one tool for each surface. The browser use tool lets Claude navigate, read and interact with webpages in your own browser environment, which fits the carrier site. The computer use tool gives Claude screenshot, mouse and keyboard control of a desktop environment, which fits the old program.

In both cases the company supplies the browser or desktop. To wire it up, the Python and TypeScript SDKs include the browser and computer use SDK toolsets. These are classes that connect the browser use tool or the computer use tool to the environment that you provide.